# Test plan: four acceptance checks for a Claude Fable 5 harness

The harness is the application code that runs a long, asynchronous agent loop around Claude Fable 5. It defines this client-side tool:

```json
{
  "name": "send_to_user",
  "description": "Display a message directly to the user. Use this for progress updates, partial results, or content the user must see exactly as written before the task finishes.",
  "input_schema": {
    "type": "object",
    "properties": {
      "message": {
        "type": "string",
        "description": "The content to display to the user."
      }
    },
    "required": ["message"]
  }
}
```

**Check 1: verbatim display.** When the model calls `send_to_user`, the UI shows `message` unchanged and the harness returns a simple acknowledgement as the tool result. Tool inputs are never summarized, so the text reaches the application intact and the turn stays open.

**Check 2: the tool is prompted.** Confirm that the system prompt tells the model when to call the tool. With the definition alone, Claude Fable 5 rarely calls it.

**Check 3: no token countdown.** Inspect what the model receives and remove explicit context-budget counts where possible. In very long sessions, Claude Fable 5 occasionally proposes a new session, offers to summarize and hand off, or trims its work, and a visible countdown is the most frequent trigger.

**Check 4: valid turn endings.** For autonomous pipelines using the suggested system reminder, read the final paragraph of sample runs.

| Final paragraph | Matches the reminder? |
|---|---|
| Task complete | Yes |
| Blocked on input only the user can provide | Yes |
| Follow-up offered after the task is done | Yes |
| Plan, analysis, question, next steps or promise about undone work | No; that work should be done now with tool calls |